# What an LLM gateway passes upstream for Claude Code, and what it can keep

An LLM gateway sits between Claude Code and the upstream provider that runs the model. The request headers it receives fall into two groups: those the provider needs and those the gateway can use for itself.

**Headers that travel upstream unchanged.** `anthropic-version` and `anthropic-beta` head this list. Three more entries depend on the deployment:

| Forward | When |
| :- | :- |
| `anthropic-workspace-id` | The upstream is the Claude Platform on AWS |
| `Authorization` | The gateway has no key of its own and authenticates to Anthropic with the developer's claude.ai login |
| `X-Amzn-Bedrock-*`, such as the Guardrail headers | The upstream is the Amazon Bedrock Invoke API |

`anthropic-version` states the API version, currently `2023-06-01`. A similarly named body field, `anthropic_version`, also appears in requests that use the Amazon Bedrock or Google Cloud's Agent Platform format. That field holds the provider dialect string, so it is not a copy of the header.

`anthropic-beta` is a comma-separated list of capability values. Claude Code releases change the list, which is why the gateway should relay it verbatim instead of permitting only known values. For a developer who authenticates with a claude.ai login, the list includes an OAuth capability that the upstream requires. Those requests fail with `401` if it is stripped.

**Headers that can stop at the gateway.** The `x-claude-code-*` headers and the developer's gateway credential serve routing, attribution, and tracing. A gateway can read them for those purposes without sending them on to the provider.